An online bookshop already has an inventory agent in service, and the owner now wants a person to confirm each stock adjustment. The developer needs to change the agent he has, which runs on Claude Managed Agents on Amazon Bedrock (beta).

He begins by reading the agent. Then he updates it with the permission policy `{"type": "always_ask"}`, which makes each call wait for approval. The policy goes on the toolset's `default_config.permission_policy` and on each `configs` entry (a per-tool setting) that shows another policy, because an entry's policy overrides its toolset's.

Next he reads the agent back as a check. If any entry still shows another policy, he updates the agent again with `{"type": "always_ask"}` on that entry. Both updates replace the agent's `tools`, so each must carry everything in `tools` that he wants to keep.